**The repair window for a Google Cloud Storage bucket**

A game studio uses Claude to write dialogue for side characters. On Friday its Google Cloud Storage bucket stops accepting Anthropic's writes, and an engineer suggests moving the workspaces to a fresh bucket on Monday instead of fixing the old one.

With Enterprise Frontier Safeguards (EFS, in beta), both parts of that idea put data at risk. The unwritten data is Sealed Safety Data: prompts, responses and model reasoning encrypted in Anthropic's format. Anthropic retries failed writes, but to avoid losing the data the studio needs to restore the bucket within about 46 hours of the request and leave every workspace on that same bucket. By about 72 hours after the request, Anthropic stops retrying and then deletes the data. Nobody can recover it afterward.

The studio should repair the existing bucket over the weekend and alert its Anthropic account team immediately.